When macroeconomic research involves comparing releases, reviewing forecasts or studying historical availability, the FXMacroData plugin for Claude has a skill intended for that work. It keeps the evidence of a figure's source, its revisions and its publication time. Listed with the plugin's other two skills, fxmacrodata and macro-evidence, it is called research-provenance.